**I added a contractor and a build bot to a "staging" workspace in our Claude organization. That confines them to staging and away from Skills in Default, correct?**

It doesn't. Workspace membership is additive here. Every service account can use the Default Workspace, and so can every user whose organization role allows API access, on top of any workspace you add them to. Your bot, and the contractor if their role permits API access, can still reach Default. A key with access there can read, use and delete all the custom Agent Skills uploaded to it. Keep any Skills that must stay separate in a workspace of their own, and access them only with API keys scoped to that workspace.